`400` and `404` point to different problems with a `marketplace_id` in the Claude Enterprise Plugins API. A `400` means the value lacks the `marketplace_` prefix that IDs such as `marketplace_01Lp8uM5qS1yG6tV3aW4kQ7r` carry. A `404` means the prefix is there but the ID either does not resolve or belongs to another organization. `GET /v1/organizations/plugin_marketplaces` lists the organization's marketplaces and members' personal marketplaces, and is the way to find a marketplace's ID.